**Q: Several teams at my company send Claude traces to one OpenTelemetry backend, and each team has its own workspace. Is there something on the spans that I can group by?**

Yes. OpenTelemetry spans from the Claude API and the Anthropic SDK can carry two string attributes for this:

- `anthropic.workspace.id` is the ID of the workspace that the work runs in.
- `anthropic.organization.id` is the organization ID.

With one workspace per team, grouping by `anthropic.workspace.id` separates the teams' spans. If the backend receives traces from more than one organization, `anthropic.organization.id` separates those. Both are common attributes that spans can have, so write queries that also handle a span where one of them is missing.